A tool use conversation loop for Claude on Amazon Bedrock repeats a fixed cycle. It sends the current messages to Claude, adds Claude's response to the message history, and examines the stop reason, the value explaining why Claude stopped generating. If that value is "tool_use", the loop runs the requested tools, adds their results to the conversation and starts another round. Any other stop reason ends the loop.